Updating the Claude Code extension for VS Code to 2.1.304, or any newer version, is the fix for one case of past conversations not showing up in Session history or the sessions list. That case concerns people who use the `claudeProcessWrapper` setting. With the setting in use, the update is what lets the absent conversations be seen.